CloudTrail records the calls made to your AWS KMS key when that key is used for customer-managed encryption keys (CMEK) on Claude Platform on AWS. The condition is that the key, after being attached to a workspace, has taken effect. From then on, CloudTrail is the place to look for calls to the key.